**Claude Code artifacts: plan availability**

Artifacts, the live and interactive web pages that Claude Code publishes from a session to claude.ai, are available on five plans: Pro, Max, Ultra, Team, and Enterprise. Being on one of these plans is only part of the picture, because further availability requirements also apply. A user on an eligible plan should therefore check the full set of requirements when Claude Code does not publish an artifact.